**MCP tunnel on Docker Compose: which owner and mode for the `data` folder?**

For a Claude Enterprise MCP tunnel deployment, use owner `65532`, group `65532` and mode `0700`. Run this from the deployment directory:

```bash
sudo install -d -m 0700 -o 65532 -g 65532 data
```

Those numbers match the reference `docker-compose.yaml`, where every service of the stack runs with `user: "65532:65532"`. The `setup` service mounts the whole directory as `./data:/data` and uses it as its output location. The `mcp-proxy` service mounts only `tls.crt` and `tls.key` from it, and `tunnel-client` mounts only `connect-token`. The command is one reason the deploying user needs `sudo` as well as Docker access.